The system prompt behind a franchise management app now holds pages of pasted reminders about how the restaurant chain wants its franchise agreements summarized. The developer keeps adding to it and wonders whether the model itself could learn the chain's conventions.

Fine-tuning is the advanced technique for that. Claude is trained on a custom dataset that matches the specific legal summarization need, so that it adapts to the use case. For this app, the dataset would pair original franchise agreements with corrected summaries of them, drawn from cases where Claude's output was inadequate.

Availability is the first thing to check. Fine-tuning Claude is currently offered only through Amazon Bedrock, so the training work has to happen there. The AWS launch blog has more detail: https://aws.amazon.com/blogs/machine-learning/fine-tune-anthropics-claude-3-haiku-in-amazon-bedrock-to-boost-model-accuracy-and-quality/.